**Recognizing a computer tool call**

A call to a computer tool in Claude's beta Messages API can be identified by `toolset_name: "computer"`, while `name` says which member tool was called, such as "zoom" or "scroll". The block also has `type: "tool_use"`, a string `id` and an `input` whose shape depends on the tool, and it may include a `caller`. Types built this way include `BetaComputerZoomToolUseBlock`, `BetaComputerScrollToolUseBlock`, `BetaComputerScreenshotToolUseBlock` and `BetaComputerWaitToolUseBlock`.

```
type: "tool_use"
id: string
input: BetaComputerZoomInput
name: "zoom"
toolset_name: "computer"
caller: optional BetaToolUseCaller
```